Late on a Friday, Svetlana needs to unlink one Claude Tag Bundle from one Slack channel, and building a script for a single change feels excessive. She has a terminal open and both identifiers in hand.

A single curl command to Detach Bundle, the beta Claude API organization endpoint, does it. She sets `BUNDLE_ID` to the Bundle's `capp_` identifier, `TARGET_ID` to the Bundle Target's `btgt_` identifier (never the Slack channel's own identifier), and `ANTHROPIC_API_KEY` to her key:

```bash
curl https://api.anthropic.com/v1/organizations/claude_tag/bundles/$BUNDLE_ID/targets/$TARGET_ID \
    -X DELETE \
    -H 'anthropic-version: 2026-10-21' \
    -H 'anthropic-beta: experimental-claude-tag-2026-10-21' \
    -H "Authorization: Bearer $ANTHROPIC_API_KEY"
```

Success returns HTTP 200 with `type` equal to `"bundle_target_deleted"`. If she runs the command a second time, she gets 404.